**Will Claude Sonnet 5.6 last through a project ending in autumn 2027?**

*My client project runs until October 2027 and I'd hate to swap models halfway. Is Sonnet 5.6 covered? And what if we slip into 2028?*

October 2027 falls inside the stated window. Claude Sonnet 5.6 was released on December 21, 2026, its status is Active (latest), and its retirement is set for not sooner than December 21, 2027, one year after launch.

Read that date as the earliest possible retirement. It is not an announced shutdown day, and it also makes no promise beyond itself. If the project may run into 2028, leave room in the plan for a model change and check the model's status as that date gets closer.